# Design note: a Slack request channel run with Claude Tag

**Goal.** People post requests in #ops-requests, and Claude Tag (Claude in Slack, addressed as `@Claude`) picks them up and reports on them weekly.

**Decision 1: confirm access first.** What Claude can do varies by channel, and without grounding it may suggest tasks that it can't perform in this one. Setup begins with:

```text
@Claude what can you access from this channel?
```

**Decision 2: save a pickup rule.** Requesters shouldn't have to remember to tag Claude.

```text
@Claude remember for this channel: treat every top-level post as a task and pick it up without waiting for a mention.
```

Claude already responds to untagged posts when it judges a reply is warranted, and this channel-memory rule becomes part of that judgment. The known limit is that Claude may not respond to a post that specifies no need, or to one a teammate has already claimed. Requesters should state a concrete ask.

**Decision 3: audit schedules before adding one.** Routines, the scheduled jobs Claude runs in a channel, are channel state that anyone before us may have configured. We ask `@Claude what routines do you have set up in this channel?` to avoid a duplicate. Inside a thread we send `@Claude !scheduled`, because the plain-language question there lists that thread's routines first and may leave out the others.

**Decision 4: one weekly routine, created in plain language.**

```text
@Claude every Friday at 3pm, post a summary of this week's requests: how many, top themes, and anything still unrouted.
```

Naming the schedule and contents produces comparable posts from week to week. The "still unrouted" clause adds a sweep for dropped requests to the recap.